Kwame's fix for Anthropic's C# SDK is ready, and the empty description box is the last step. He checked most of it by hand but could not verify one path, and he is unsure how much to say.

The anthropic-sdk-csharp CLAUDE.md guide sets out what a good pull request description contains. It says what was wrong, where a short before/after helps. It says what changed. It says what gives confidence, namely the test that failed before the change and passes after it, plus any manual verification. The description also calls out behaviour changes and anything left unverified. Kwame writes a brief before/after, summarizes the change, names his failing-then-passing test and his manual checks, notes the behaviour difference that callers will see, and states plainly which path he did not verify.